Keeping a build consistent with established design patterns is the aim of one feature in the Claude marketplace's Figma connector. It works by pulling variables, components and layouts out of a design. The connector's listing calls this capability "Extract design context from layers" and counts it among the key features of the Figma MCP server, the server behind the connector.